**We apply NTFS compression and EFS across user profile folders. That should be invisible to apps, so Claude Desktop won't care, right?**

It can matter. On Windows devices running Claude Desktop for Claude for Government, NTFS compression and Encrypting File System (EFS) policies can prevent the app's virtual machine from starting. Exclude this folder from both kinds of policy:

```
%LOCALAPPDATA%\Claude-3p
```

The virtual machine is where Cowork, the agentic workspace in Claude Desktop, runs the shell commands that Claude issues. Advanced file analysis in Chat uses the same virtual machine, so both features are at stake if the folder stays compressed or EFS-encrypted.